**MCP tool call timeouts in Claude Code**

A tool call timeout is what happens when an MCP tool, a tool that an MCP server offers to Claude, takes too long to respond. After Claude calls the tool, Claude Code waits for the response. That wait has a limit. Once the tool has taken too long, the call times out, and Claude receives an error message in place of the result it asked for. A tool with long work to do can prevent this by sending progress updates, which are short messages that say how far along it is.